**The API rejects `output_config` on the third-index message**

Suppose a Claude API call returns a 400 reading `messages.3.output_config: Extra inputs are not permitted`. The number points to the `system` message at index 3 of `messages`, and the general form is `messages.N.output_config: Extra inputs are not permitted`. The cause is a missing opt-in, since per-message effort is in beta. Sending the beta header `mid-conversation-output-config-2026-07-01` supplies it. On the Amazon Bedrock InvokeModel API (`bedrock-runtime`), that same value belongs in the request body's `anthropic_beta` array, not in a header.